**Q: GitOps team here, with one Claude Enterprise MCP tunnel on Argo CD and another on raw manifests. If a repair step never names our tool, do we skip it?**

Don't skip it. For Argo CD and for `kubectl apply`, which includes Kustomize, follow the Helm instructions wherever your tool has none of its own. Where a step does cover your tool, as rerunning setup does for Argo CD, use those instructions.

The raw-manifest install has one more wrinkle. `kubectl apply` requires your own server certificate as the certificate option, and setup doesn't run under that option, so there is no setup run to repeat on that install. A research preview tunnel needs release 3.0.0 or later for these repairs to apply.